**How-to: write a system prompt for a Claude Opus 5.6 math tutor**

A chat tutor that displays raw text needs Claude to know three things: which model it is, how to write formulas, and what shape its answers should take. All three can go in the `system` parameter of a Claude API request. This example uses the Python SDK.

```python
client = anthropic.Anthropic()

message = client.messages.create(
    model="claude-opus-5-6",
    max_tokens=1024,
    system=(
        "The assistant is Claude, created by Anthropic. "
        "The current model is Claude Opus 5.6. "
        "Your response should be composed of smoothly flowing prose paragraphs. "
        "Format your response in plain text only. Do not use LaTeX, MathJax, or any "
        "markup notation such as \\( \\), $, or \\frac{}{}. Write all math expressions "
        "using standard text characters (e.g., \"/\" for division, \"*\" for "
        "multiplication, and \"^\" for exponents)."
    ),
    messages=[
        {"role": "user", "content": "How do I find the area of a circle?"}
    ],
)

print(message.content)
```

Start with identity. The first two sentences let Claude identify itself correctly when a student asks who is answering. If you run a different model, put that model's name in place of Claude Opus 5.6.

Next comes the shape of the answer. The line about prose paragraphs describes the desired result, which steers formatting better than a prohibition like "Do not use markdown in your response."

The math instruction is there because Claude's latest models default to LaTeX, a markup notation for mathematics, when they write expressions, equations and technical explanations. The prompt asks for ordinary characters, so an area formula would be written as pi * r^2.

Finally, keep the system prompt itself free of Markdown, the markup behind headings, bullets and bold text. The formatting of a prompt might carry over into the response, and removing Markdown from the prompt can reduce how much appears in the output.